How a customer qualified for zero data retention (ZDR) decides what you write to their Claude user profile. If you found them in Anthropic's eligibility list, record which version you used: `{"type": "list", "eligibility_list_id": "elst_..."}`. If they satisfy criteria that Anthropic approved in writing, `{"type": "policy"}` is the value, although organizations required to name a list version receive `400` for it. Either value goes under the `efs_edc_20261119` key of `policy_attestations`, in an update sent with the `platform-efs-attestation-2026-11-05` beta.